Listing all sessions in the Claude API's beta Sessions API does not require a hand-written loop over `next_page` cursors. In Python, looping with `for session in client.beta.sessions.list()` visits them all, and TypeScript does the same with `for await (const session of client.beta.sessions.list())`. Other languages use a named method. Ruby has `client.beta.sessions.list.auto_paging_each`, PHP has `$client->beta->sessions->list()->pagingEachItem()`, and C# has `(await client.Beta.Sessions.List()).Paginate()`. Java uses `client.beta().sessions().list().autoPager()`, while Go uses `client.Beta.Sessions.ListAutoPaging()`. Each is that Claude client SDK's auto-paginating iterator.